**Planning a project that runs longer than a month**

An agent that produces datasets and build files across a two-month effort will lose whatever sits only in its sandbox. Claude Managed Agents (beta) preserves sandbox state for 30 days counted from creation, and a session resumed after that begins with a fresh sandbox. If later steps rely on those files, ask the agent, ahead of day 30, to save the ones that matter to outputs.